Scan Triage, a skill in the NightVision plugin on the Claude plugin marketplace, interprets security scan results. It reads output from two scanning engines, ZAP and Nuclei, supplied in either SARIF or CSV format. The skill then pinpoints the vulnerable code by using Code Traceback annotations. It can be invoked directly with `/scan-triage`.